Before connecting anything to his accounts, a bookkeeper for a landscaping firm wants to know exactly which actions a virtual card add-on for Claude makes available. A general description is not enough for him; he wants the names.

The Privacy.com plugin for Claude provides ten tools, shown under "Tools" on its marketplace page at claude.com/marketplace/plugins/privacy:

- get_card
- get_pan
- list_cards
- list_transactions
- close_card
- create_card
- pause_card
- unpause_card
- update_card_memo
- update_card_spend_limit

Sorting them by their first word, the bookkeeper finds two that begin with "get," two with "list" and two with "update," plus one each for closing, creating, pausing and unpausing a card. He can compare these ten names against the card tasks he handles for the firm.